Support lead Mei approved a refunds workflow in her team's AI tool. Later the tool asked her again, this time about a second workflow stored in a subfolder of the first. She wonders whether the repeat prompt is a bug.

If the tool implements SEP-2640, the Model Context Protocol (MCP) Skills Extension (created 2026-04-23, Final), the prompt is required. A skill is a directory with a `SKILL.md` of instructions, and one skill can contain another. Approval is per skill, so saying yes to the outer one does not cover skills nested inside it. Activating a nested `SKILL.md` takes fresh, explicit consent from her.

Permissions follow the same line. The nested skill's `allowed-tools` frontmatter field has no effect unless that skill is activated under its own approval. Without these rules, a server could bring in new instructions and permission requests on the strength of Mei's earlier approval.